**I'm sizing a worker pool for one workspace's Claude traffic. Is a plain call to the workspace rate limits endpoint enough to know what applies to it?**

Not with the defaults. `/v1/organizations/workspaces/{workspace_id}/rate_limits` answers a narrower question: which limits has this workspace overridden? Whatever it inherits from the organization is left out of the default response. Pass `include_inherited=true` to have the Rate Limits API add those inherited values. In the Python SDK:

```python
import anthropic

client = anthropic.Anthropic()

rate_limits = client.organization.workspaces.rate_limits.list(
    "wrkspc_01JwQvzr7rXLA5AGx3HKfFUJ",
    include_inherited=True,
)

for entry in rate_limits:
    for limit in entry.limits:
        print(f"{limit.type}: {limit.value} ({limit.source.type})")
```

`source.type` is `workspace` for a stored override and `organization` for an inherited value. The call requires Admin API credentials.